*Our pipeline fails the build only when `drop_block_probe.py` exits with 2, and I planned the same rule for `prefix_diff.py`. Reasonable?*

It misses cases in both tools, which check Claude's preserved thinking (replayed `thinking` blocks must match the conversation that produced them, on models such as Claude Haiku 5.5). The probe exits 0 when nothing broke, 1 when a conversation was inconclusive, and 2 when at least one conversation broke. These codes are not ordered by severity, so the signal for CI is any non-zero exit.

The diff script, `prefix_diff.py`, compares consecutive requests and exits 1 on any mismatch or chain break. A rule that waits for 2 would pass a build in which the diff found a mismatch.